A game studio's playtest-feedback agent runs on several self-hosted Claude Managed Agents servers that share a Postgres database. The developer wants a server with spare capacity to check for waiting work more often than once a second.

That frequency is `scheduler.claim_poll_interval`, with the environment variable `CMA_SCHEDULER__CLAIM_POLL_INTERVAL`. It sets how often a server that has a free turn slot, meaning room to run another turn, looks in the database for waiting work. The default is `1s`, and the shortest allowed interval is `50ms`.

A value such as `250ms` in the YAML settings file makes a server with a free slot look four times a second once it has restarted. The setting applies only with `store.backend: postgres`, so it isn't relevant to a server that uses the `memory` store.